Paying by ACH bank transfer takes two steps for an organization that is already on the Claude Team plan and wants self-serve Enterprise, the version bought online. The upgrade itself goes on a credit card, so the organization needs a card ready even if it plans to pay from its bank later. Only once the upgrade has finished does the change to ACH become possible, and it is made under Organization settings > Billing.